**Worked example: building the reminder calendar for a Kustomize install of a Claude Enterprise MCP tunnel**

Priya deploys the tunnel stack for a Claude Enterprise MCP tunnel with Kustomize and `kubectl apply`. She wants a calendar that keeps requests flowing, and an expired connect token, server certificate or certificate authority (CA) would each make them fail. Her calendar therefore needs three entries.

**Step 1: identify the certificate option.** The three options are setup token, your own CA, and your own server certificate. All `kubectl apply` installs use the last one, so her rows are settled.

**Step 2: find each date and action.**

| Credential | Where the date comes from | Action before it |
| --- | --- | --- |
| Connect token | The tunnel's page in claude.ai | Replace the connect token |
| Server certificate | Set by Priya | Renew it herself |
| CA of the server certificate | Set by Priya | Replace it herself |

The first row would look the same under any certificate option.

**Step 3: leave out what doesn't apply.** A colleague suggests adding a check that the stack's daily renewal runs. That check is for installs that use a setup token or your own CA. With her own server certificate Priya skips it, and the renewal is her job.

**Step 4: pick the instructions to follow.** Where `kubectl apply` (Kustomize included) has no steps of its own, she follows the Helm instructions, as Argo CD users do. Those assume `values.yaml` and the name `mcp-tunnel`. If her install had another install name, she would write that name wherever `mcp-tunnel` appears in a step or command.